**What are the gotchas with search result blocks on Claude Managed Agents, compared with plain Messages API calls?**

There are three. First, placement is narrower: Managed Agents accepts a `search_result` block (your retrieved text plus its `source` and `title`) only inside a tool result, while the Messages API also allows one directly in a user message. Second, you set `citations.enabled` to `true` in each block that the tool returns:

```json
"citations": {"enabled": true}
```

Third, `agent.message` events don't include citations. If your interface reads those events, it won't find citation data in them, even when every block has citations enabled.